A QA analyst noticed the word "undefined" inside a string that a TypeScript port had written, though the compiler had raised nothing. The cause is a language difference: Python sequence indexing raises IndexError out of bounds, while JavaScript returns `undefined`.

The run1-toml difference report in Anthropic's code-migration-kit-with-claude-code repository recorded this case in a port of toml 0.10.2. Python's `_dump_str('\x01')` raised IndexError. Translation A, the rulebook-guided port, read `parts[1]` out of bounds and shipped `"01xundefined"` through silent concatenation, with zero flags under the existing rules.

Amendment 2 proposed a rule for S2, the rulebook section holding mappings such as None→null. Any translated index or `.at()` access whose Python counterpart can raise would have to replicate the throw with an explicit bounds check, or carry a marker.